The ticket-triage skill in Anthropic's customer-support plugin includes routing rules that name Engineering and Product as two of the teams a support ticket can be sent to. Engineering receives confirmed bugs needing code fixes, infrastructure issues and performance degradation. Product receives feature requests with significant demand, design decisions and workflow gaps. Bugs that still require investigation go instead to Tier 2, the senior support queue.